**The Meta Ads by Markifact listing says "Verified." That's about who the developer is, right?**

That's correct. Meta Ads by Markifact, a plugin for handling Facebook and Instagram ads in Claude, carries the Verified developer tier in the Claude marketplace. The marketplace explains the tier in these words: "Verified plugins come from developers whose identity Anthropic has verified." For this plugin the developer is Markifact, so the label tells you that Anthropic has verified Markifact's identity. The label appears in the listing's developer tier field, and the definition given there refers to the identity of the developer behind the plugin.